**Incident review: access-denied alerts on an AWS KMS key used with Claude Platform**

*Summary.* An alert fired on access-denied errors in AWS CloudTrail for the AWS KMS key that serves as our customer-managed encryption key (CMEK) on Claude Platform. The errors turned out to be expected, and the key needed no change.

*What happened.* An administrator attached the key to a Claude workspace, and CloudTrail recorded four access-denied errors against it. The on-call engineer suspected a broken key policy.

*Explanation.* On Claude Platform and Claude Enterprise, Anthropic runs a check on a CMEK key in three situations: when someone verifies the key, when someone attaches it to a workspace, and when someone views it on claude.ai. Each check writes four access-denied errors to CloudTrail. One attach accounts for all four events that we saw.

*How we confirmed it.* The events showed `userIdentity.accountId` as `915198916910`, the account ID that appears on these expected errors. That ID identifies them only in combination with two other values, so we compared those too, and both matched.

*First fix, rejected.* The initial proposal muted every event whose `requestParameters.encryptionContext.associatedData` was `Y21lay12YWxpZGF0aW9u`. We dropped it because any caller can set that value, so the rule could have hidden denied calls that had nothing to do with Anthropic's check.

*Adopted fix.* The alert now skips an event only when all three fields match:

* `requestParameters.encryptionContext.associatedData`: `Y21lay12YWxpZGF0aW9u`
* `userIdentity.accountId`: `915198916910`
* `resources.ARN`: `arn:aws:kms:<REGION>:<AWS_ACCOUNT_ID>:key/<KEY_ID>`, with our key's region, account and key ID filled in

A denied call that differs in any of these fields still raises the alert.